**The Claude revocation endpoint takes an `ocon_` ID. Where would my app have received that?**

In the token response to the authorization code exchange. For a `billing:attribution` connection in Claude Platform OAuth (a Beta Service that might not be suitable for production use), the `authorization_code` grant returns a `connection_id` field with a value like `ocon_01HV9Z`. The `refresh_token` grant omits it, so refreshing won't hand it to you later. Save it when you first exchange the code.

That value goes in the `connection_id` parameter at `https://auth.claude.com/v1/oauth/revoke` to end that one connection. If you didn't keep it, the same endpoint also accepts `user_profile_id`, which ends all of your app's connections on that user profile.